**Team style guide: constants, symbols and file paths with the Anthropic Ruby SDK**

These conventions apply to code that calls the Claude API through the `anthropic` gem in a project checked by Sorbet.

**Rule 1: Treat SDK enum values as symbols.** The gem provides comprehensive RBI definitions (Sorbet's type definition files) and does not depend on `sorbet-runtime`. It therefore offers no `T::Enum` instances. What it has instead are "tagged symbols," which are always primitive values at runtime, so don't write code that expects an enum object.

**Rule 2: Name the model with its constant.** Write `Anthropic::Model::CLAUDE_OPUS_5_6`. The literal `:"claude-opus-5-6"` is equally permissible, because enum parameters have a "relaxed" type that accepts both. We prefer the constant since it preserves the tagged type information.

**Rule 3: Do the same for `service_tier`.** `Anthropic::MessageCreateParams::ServiceTier::AUTO` and `:auto` are both accepted, and the constant evaluates to `:auto`. The difference shows up in the checker, where `T.reveal_type` on the constant gives `T.all(Anthropic::MessageCreateParams::ServiceTier, Symbol)`.

```ruby
anthropic = Anthropic::Client.new
anthropic.messages.create(
  max_tokens: 1024,
  messages: [{role: "user", content: "Hello, Claude"}],
  model: Anthropic::Model::CLAUDE_OPUS_5_6,
  service_tier: Anthropic::MessageCreateParams::ServiceTier::AUTO
)
```

A literal in existing code is not a bug, and reviewers need not block a change over one.

**Rule 4: Upload files on disk as a `Pathname`.** Add `require "pathname"` and wrap the path. The SDK then sends the file name and does not page a large file into memory. Take the new file's ID from the returned metadata.

```ruby
require "pathname"
file_metadata = anthropic.files.upload(file: Pathname("/path/to/file"))
file_id = file_metadata.id
```